Any time the setup of its morning traffic-bulletin agent needs a tweak, a community radio station's script retires the whole recurring job and builds a fresh one. The job's ID changes each time, and every place that stored the old ID has to be edited.

Claude Managed Agents (beta) can change an existing scheduled deployment, the `depl_` object that runs an agent on a cron schedule. UpdateDeployment is a `POST` to the deployment's own path, while CreateDeployment posts to the collection and makes a new one:

```
POST /v1/deployments/{deployment_id}    (UpdateDeployment)
POST /v1/deployments                    (CreateDeployment)
```

The Python and TypeScript SDKs expose them as `client.beta.deployments.update` and `client.beta.deployments.create`, and both set the `managed-agents-2026-04-01` beta header. An archived deployment is immutable, so the jobs that the script already archived can't be updated.